An account executive is preparing for a renewal call and wants three things in front of her: earlier meetings, past email, and a particular sequence whose name she remembers. The Outreach plugin for Claude, listed in the Claude marketplace, has a tool for each of these record types:

```
fetch_kaia_meetings
emails_search
sequence_search_by_name
```

The tool `fetch_kaia_meetings` fetches Kaia meetings. The tool `emails_search` searches emails. The tool `sequence_search_by_name` finds sequences by their name, which suits her case because the name is what she has. These three are the only tools in the plugin's list of 15 that deal with meetings, emails and sequences; the other twelve look up prospects, accounts, opportunities and users.